Code that parses proofs from the beta Access Transparency log gets three pieces of data back for each event it asks about: the position it requested, echoed as `leaf_index`; an array of base64 hashes named `hashes`; and the newest signed checkpoint as a string named `checkpoint`, from which the tree size is read. A request to the Compliance API's `GET /v1/compliance/transparency_log/inclusion` for position 41 produces this shape, labeled with the type `transparency_log_inclusion_proof`.

```json
{"type": "transparency_log_inclusion_proof", "leaf_index": 41, "hashes": ["<base64>", "..."], "checkpoint": "<signed note>"}
```